Sorted from cheapest to most expensive, the rates per million tokens run $0.20, $8, $10, $16, and $40. The lowest is a prompt cache read, followed by ordinary input, a 5-minute cache write, a 1-hour cache write, and finally output. Those five numbers are the token pricing of Claude Fable 5.2. Other Claude models price cache reads differently, so the $0.20 rate should not be assumed for them.